`items.config.cloud.networking` is the network configuration policy of a cloud environment in the `anthropic_beta_environments` data source, part of the Anthropic Terraform provider. It has two network policy types, `limited` and `unrestricted`. The `limited` type carries three attributes: `allowed_hosts`, `allow_mcp_servers` and `allow_package_managers`. The schema for `unrestricted` lists no attributes.